**Q: Don't I need special query syntax for Claude's Blackbaud connector, and one question per message? That's how database tools usually go.**

Neither is needed. With the Blackbaud connector, you ask Claude about Raiser's Edge NXT data naturally, the way you would ask a colleague. You can also combine multiple requests when that's helpful. A single message might read:

```
Show me the profile for Sarah Johnson, then draft a thank-you email for her recent donation to the Building Fund campaign.
```

That message pairs a donor lookup with a drafting task in plain language. If a combined request produces a communication, review Claude's draft before sending it, especially when it involves sensitive donor data.